# Reference Card: Which `thinking` Types Accept `block_binding`

`block_binding` is a beta object inside the `thinking` parameter of the Claude Messages API. It needs the header `anthropic-beta: thinking-binding-controls-2026-08-01`. It sets what happens under preserved thinking, the check that a replayed `thinking` block still follows the history that produced it. Its field is named exactly `prefix_mismatch_behavior`, and the permitted values are `"error"` and `"drop_block"`.

Acceptance depends on the `thinking` type sent alongside it:

| Thinking type | Model | Outcome |
|---|---|---|
| `adaptive` | Models that run the check | The type to use with `block_binding` |
| `enabled` | Claude Fable 5.2 | 400 |
| `"between_tools"` | Claude Sonnet 5.5 | `block_binding` rejected |
| `"disabled"` | Every model | 400 when `block_binding` is present |

**Requests that omit `thinking`.** Adaptive thinking is already in effect on Claude Fable 5.2 when the key is absent. Writing out the object below therefore keeps the same thinking type while giving `block_binding` a place to sit.

```json
"thinking": {"type": "adaptive", "block_binding": {"prefix_mismatch_behavior": "error"}}
```

**Models without preserved thinking.** Where the thinking type allows the object, it is accepted and acts as a no-op. The response still reports drops from the model check, a separate test of whether the current model can read a given block.

**Routes with several models.** A conversation that switches models can keep `block_binding` throughout, on one condition: each model in the route has to accept the object with the thinking type that is sent to it.